`~/.claude/channels/discord/access.json` is the access configuration file of the Discord plugin for Claude Code, published in the anthropics/claude-plugins-official repository. The file does not have to exist. When it is absent, the plugin behaves as though the DM policy were `pairing` and every list were empty, so the first direct message sent to the bot triggers pairing. Under pairing, the unknown sender receives a 6-character code, the message is dropped, and the sender is approved from the assistant session:

```
/discord:access pair <code>
```